**Before and after: rewriting an assertion helper in the Anthropic Python SDK**

Preserved thinking on the Claude API binds each thinking block to the content before it, and a block fails the prefix check when that content changes. The `input_transformations` array, found beside `usage`, reports blocks that were dropped or let through although invalid. It is empty when neither occurred, and it comes only with the beta header `thinking-binding-controls-2026-08-01` on a model that supports thinking.

The request under test:

```python
response = client.beta.messages.create(
    model="claude-opus-5-6",
    max_tokens=16000,
    thinking={
        "type": "adaptive",
        "block_binding": {"prefix_mismatch_behavior": "drop_block"},
    },
    messages=messages,
    betas=["thinking-binding-controls-2026-08-01"],
)
```

Before:

```python
assert not response.input_transformations
```

This line rejects healthy sessions. After a model switch, entries with `model_binding_mismatch` or `organization_binding_mismatch` are expected, and they make the array non-empty.

After:

```python
thinking_blocks = sum(block.type == "thinking" for block in response.content)
entries = response.input_transformations or []
print(f"thinking blocks: {thinking_blocks}, entries: {len(entries)}")
for entry in entries:
    if entry.type == "thinking_dropped":
        print(entry.path, entry.reason)
        assert entry.reason != "prefix_binding_mismatch"
```

The new version fails on one reason only, `prefix_binding_mismatch`. It also prints how many thinking blocks the response held, and `or []` guarantees a list to loop over.

Four pairs of `type` and `reason` exist. Three have the type `thinking_dropped`, with the reasons `prefix_binding_mismatch`, `model_binding_mismatch`, and `organization_binding_mismatch`. The fourth is `thinking_mismatch_allowed` with `prefix_binding_mismatch`, which can't appear here because it occurs only when the setting is unset, on some models. An unrecognized `type` or `reason` should be ignored, and this assertion passes over it.

A streaming client finds the array elsewhere: in the `message_start` event's `message`, or, following a mid-stream fallback, in the final `message_delta` event, whose copy is the one to trust.